One billing rate applies to everything Claude generates while working in Claude Code, because it all comes from the same loop as ordinary output tokens. That includes reasoning streamed before and between actions, which remains in context for the rest of the turn; structured blocks that name a tool such as Read or Edit with arguments, for Claude Code to parse and execute; and the plan, updates and closing summary. Lydia Hallie's July 7, 2026 article calls these categories thinking, tool calls and text to you.